The `tres-export-3rd-party-contacts` skill in the TRES Finance plugin for Claude Code builds its XLSX workbook in Python with `openpyxl==3.1.5`. If the library is not installed, the skill tells Claude to stop and display a message saying that openpyxl is not installed and asking the user to run this command:

```bash
python3 -m venv .venv && .venv/bin/pip install openpyxl==3.1.5
```